# Worked example: from a one-liner to a script in the Claude Code status line

Dana wants the model name and context usage in view. Claude Code's status line can do this: it runs a shell command of her choice, hands it session data as JSON on stdin, and shows the printed result in a bar at the bottom of the interface.

Her first version needs no file, because the `command` field is executed in a shell. She uses `jq`, a command-line JSON parser that may need installing, directly in the setting:

```json
{
  "statusLine": {
    "type": "command",
    "command": "jq -r '\"[\\(.model.display_name)] \\(.context_window.used_percentage // 0)% context\"'"
  }
}
```

Later she wants the folder name too, so she moves the logic into a Bash script. It stores stdin once and then queries it three times:

```bash
#!/bin/bash
input=$(cat)
MODEL=$(echo "$input" | jq -r '.model.display_name')
DIR=$(echo "$input" | jq -r '.workspace.current_dir')
PCT=$(echo "$input" | jq -r '.context_window.used_percentage // 0' | cut -d. -f1)
echo "[$MODEL] ${DIR##*/} | ${PCT}% context"
```

Both versions keep `// 0`, which stands in when `used_percentage` is null. The expansion `${DIR##*/}` turns a full path into just the folder name.

Finally she indents the text with the optional `padding` field, whose default is `0`:

```json
{
  "statusLine": {
    "type": "command",
    "command": "~/.claude/statusline.sh",
    "padding": 2
  }
}
```

The two characters come on top of the interface's built-in spacing, so the number describes relative indentation and not the absolute distance from the terminal edge.